**Surely a broken eval would be obvious from the numbers? I'd expect garbage scores if my Claude API eval had a real problem.**

That expectation is what makes an unsound eval dangerous. A broken eval produces confident-looking numbers that point in the wrong direction, toward the wrong model, prompt or configuration. The damage grows if you run a hillclimb on it, meaning repeated rounds of changes judged by the eval's score. The rounds multiply the misdirection, because what you "improve" is an artifact of the eval, and you end up with nothing useful to ship. Check that the eval itself is sound before you trust it to tell you which option is better.